**To remove one specific Claude Tag session that someone started in Slack, it's a DELETE call with the session ID, right?**

Yes. An Enterprise organization deletes a single Claude Tag session started in Slack by sending a DELETE request, with that session's ID, to the Compliance API endpoint for it. Anthropic described that endpoint as beta when it announced the feature on December 4, 2026. The request targets one session at a time, and the transcript is deleted with it. Check the ID before sending, because a deleted session can't be restored. For clearing inactive sessions automatically, the Retention period for Claude Tag sessions setting under Organization settings > Data and privacy is the other option.